A monthly recap in Claude, the saved usage summary on the Reflect page (Free, Pro, Max and Ultra plans, memory on), doesn't include sessions if it was saved before November 24. It stays that way until you regenerate it. On the web and Claude Desktop, the refresh icon next to the date range dropdown regenerates the recap for the current range.